Liam, who maintains firmware for a sensor maker, opened the same AI-written fix as two pull requests, one for each of two protected branches. The first has enough approvals, yet its check won't turn green.

This is the sibling-PR guard in Agent Approval Check, from anthropics/claude-code-action. GitHub commit statuses attach to a SHA, the hash of a commit, rather than to a pull request. Liam's two pull requests share a head commit, so a green status on one would also unblock the other. The action therefore withholds `success` while another open PR to a protected base shares the same head commit. The guard has a second rule: the action refuses to post a status on a PR whose base isn't in `protected_bases`. That input lists the base branches the check gates and defaults to the default branch.